Outside auto mode and bypass mode, Claude Code gained two extra pauses on November 12, 2026, with version 2.1.323. In a bare-repository worktree or a similar folder, a skill's inline git commands halt until the user allows them to go ahead. The second pause is a question that appears before Claude runs the `/security-review` command.